CMEK (customer-managed encryption keys) on Claude Platform extends to the Batch API and the Skills API. Data that either API stores at rest is encrypted with the customer's key instead of Anthropic's. Backups and snapshots are covered as well, because they inherit the key. A team reviewing coverage can therefore count Batch API data at rest, Skills API data at rest, backups, and snapshots on the customer-key side.